### Underscores or no underscores?

"Typing the advisor tool names from memory in Go and I keep getting the date suffix wrong. Surely it's written the same way everywhere?"

The date is the same, but the Anthropic Go SDK spells it two ways for the advisor tool (beta). The tool identifiers run the digits together as `20260301`, while the beta constant separates them with underscores:

- Union field on `anthropic.BetaToolUnionParam`: `OfAdvisorTool20260301`
- Parameter struct: `anthropic.BetaAdvisorTool20260301Param`
- Beta constant for the `Betas` slice: `anthropic.AnthropicBetaAdvisorTool2026_03_01`

So the field and struct go in `Tools` without underscores, and the constant goes in `Betas` with them. All three appear together in a `client.Beta.Messages.New` call to the Claude API.